**A colleague says that halting on a tool error means dropping the Anthropic SDK tool runner for a handwritten loop. True?**

Not in Python or TypeScript. The beta tool runner forwards tool errors to Claude by default, but both SDKs let you fetch a turn's tool results inside the loop, before the runner sends them. Make the call when the message's `stop_reason` is `tool_use`.

Python:

```python
if message.stop_reason == "tool_use":
    tool_response = runner.generate_tool_call_response()
```

TypeScript:

```typescript
const toolResultMessage =
  message.stop_reason === "tool_use" ? await runner.generateToolResponse() : null;
```

Look through the returned content for a block whose `is_error` is set. From there you have two choices: raise (Python) or throw (TypeScript) to stop the loop early, or log the error and carry on so that Claude deals with it.